**Why `ls *.ts` stopped asking for approval**

Listing TypeScript files with `ls *.ts` in Claude Code no longer triggered a permission prompt after April 16, 2026. That behavior came from Claude Code 2.1.111, which exempted read-only bash commands that use glob (wildcard) patterns. A command that began by changing into the project directory, in the form `cd <project-dir> &&`, was likewise allowed through without the prompt in that version.